**Code graders**

A code grader is custom code that evaluates a model's output programmatically during prompt evaluation, and it can implement any programmatic check. Claude Academy's course on Claude with Google Cloud's Vertex AI lists four common uses: checking output length, verifying that the output does or doesn't contain certain words, validating syntax for JSON, Python or regex, and computing readability scores to ensure an appropriate reading level.